Chat and Cowork, in Claude Desktop versions before version 4 connected to Claude for Government, appear in one of two places: as tabs at the top of the sidebar next to Code, or as a choice in the message box. Pick one before typing. Chat handles questions, web searches and attached files, and Cowork is for working in a folder. Where Cowork is a tab, projects are on that tab. If Cowork can't be selected, you don't have it on this computer.